An add-on, in the Anthropic Java SDK, is an extra artifact that supplies either a cloud platform integration or the client-side MCP helpers. It is installed next to the core `anthropic-java` artifact, because that core artifact is the one providing `AnthropicOkHttpClient`. Both dependencies should carry the same version number. Below, the MCP add-on is paired with the core library; for a different add-on, its artifact name takes the place of `anthropic-java-mcp`.

```kotlin
implementation("com.anthropic:anthropic-java:3.27.0")
implementation("com.anthropic:anthropic-java-mcp:3.27.0")
```